**Decision guide: which Paycor WISE Assistant skill fits the request?**

The Paycor WISE Assistant plugin for Claude provides skills, which are named components that each carry a description of when to use them. The three questions below match a request to the right skill.

**1. Is the user asking for an answer from their Paycor data?**
If so, the skill is `ask-wise`. It is meant for questions about benefits, time, payroll, HR or employee data whose answers should come from what the user has in Paycor. Checking a PTO (paid time off) balance is one example, and a request worded as "ask WISE" is another.

**2. Does the user want a document placed in their Paycor records?**
That request goes to `upload-to-wise`. The information travels into Paycor in this case. Typical requests are attaching a certificate to an employee, uploading a form that has been signed, and filing a W-4.

**3. Is the user working in Claude for Excel, with data in the open workbook?**
Claude for Excel is the Claude add-in that runs inside Microsoft Excel, where the workbook is open and there is no file access. When a user in that setting wants to send data from the open workbook to WISE, the skill is `send-excel-data-to-wise`. Its description restricts it with the words "ONLY for Claude for Excel", so it is not the choice in any other setting.

The first two questions turn on what the user wants done. The third also depends on where Claude is running.